An accountant is building next year's budget from a warehouse lease. One wrong rent figure or a misread date would carry through every month of her spreadsheet, so she asks whether an automated summary verifies its numbers or only displays whatever it extracted.

The Claude marketplace listing for CREparser Lease Abstraction speaks to her question. It states that "CREparser finds every quoted clause in the PDF and checks each figure and date before anything is shown." That claim has two parts. Every clause that the summary, called a lease abstract, quotes is located in the lease PDF, and each figure and date is checked. According to the listing, both steps happen before anything is displayed. The accountant attaches the lease, receives the abstract, and can follow any term to its highlighted clause to compare the amount or date with the lease wording.